**Q: One of our admins mentioned claiming some promotional credits for Claude Code Review a while ago, but nobody remembers when they run out. Would the Compliance API have a record?**

Yes, the activity type is `claude_code_review_promo_enrolled`. It records that an organization admin enrolled the organization in a Claude Code Review promotion, for example by claiming promotional credits.

```
GET /v1/compliance/activities?activity_types[]=claude_code_review_promo_enrolled
```

The required `promo_id` string identifies the promotion. The `expires_at` field, in date-time format, tells you when the organization's promotional access or credits expire. Since `expires_at` is optional and can be null, a given activity may not include an expiry date.